**Our agent reads fetched pages and gets messages from other session threads. With `auto` in Claude Managed Agents, is that text harmless to the permission check since I didn't write it?**

Don't assume so. The server that evaluates tool calls under the `auto` policy treats session content as material to assess and does not follow it as instructions. Tool results, fetched webpages, MCP server responses and messages between session threads also don't count as your intent.

The server can still read all of them, and text inside them can influence a decision, even toward allowing a call. A call judged safe runs before any person sees it, so use `always_ask` on a tool whose calls need human review.